Someone opens an agent in an internal editing tool, and a colleague saves a change to it before the first person submits. To have Claude Managed Agents reject the stale edit rather than apply it, the tool sends the version number it read (an integer, 1 or higher) with `POST /v1/agents/{id}`. That number no longer matches the agent's current version, so the response is a 409 and the tool must re-read and retry. The mechanism is optimistic concurrency through the `version` field, the recommended default for interactive callers.